Citing specific information from input documents instead of making things up, and handling more input data through a longer context window, were two advantages one company reported for Claude after comparing models for generating sales strategies. A context window is the amount of text a model can take in at once. The company was Tome, whose Head of AI, Ves Stoyanov, said Claude's results were consistently better than those of the other models. His statement in Anthropic's case study gives no model version.